Staff at a language-exchange app use a small internal viewer to read messages that have been flagged. One morning a read fails as unauthorized, and the developer spends an hour inspecting the organization's keys, all of which are active.

The viewer sends an access token, and that changes where to look. In the Compliance API, a flagged message read that sends an access token needs no API key. Such a read returns a 401 error when the token is invalid, expired or revoked, so the token is the credential to examine.

This differs from the other 401 Unauthorized cases, where a Compliance Access Key (`sk-ant-api01-...`) or Admin API key (`sk-ant-admin01-...`) fails to authenticate. A 401 is not a status to retry unchanged. If the developer escalates to support, the report should include the value of the `request-id` response header.